**Legacy ZDR: moving to EFS by API or Console**

Legacy Zero Data Retention (ZDR) workspaces move to Enterprise Frontier Safeguards (EFS, in beta) when a customer-owned bucket is attached through the Admin API. The request can fail with a `message` saying that the workspace can't move to your own storage. In that case, create a workspace with the bucket already attached. In the Claude Console on Claude Platform on AWS, an organization with a Legacy ZDR arrangement uses a new workspace, selecting the **Enterprise Frontier Safeguards** card and the bucket while creating it.